`workspace_geo` is the `data_residency` setting of the Anthropic Terraform provider's `anthropic_workspace` resource that names the geographic region for workspace data storage. It is a String whose only available value is "us", and 'us' is also the default when it is omitted. The setting is immutable after creation: it can only be given when the resource is created, and a Terraform plan that changes it fails.

```terraform
workspace_geo = "us"
```